**We deployed `"ttl": "1h"` a minute after our last default-lifetime Claude request, and the new call read the cache. How long does that entry live now?**

Five minutes from that read. When a Claude API request reads a prompt cache entry that was cached with a 5-minute TTL (time to live), the entry's 5-minute lifetime restarts. This holds even though the reading request now carries:

```json
"cache_control": {"type": "ephemeral", "ttl": "1h"}
```

Don't assume the entry will still be there half an hour later on the strength of that read. To see whether a request wrote anything with the 1-hour lifetime, look at `usage.cache_creation.ephemeral_1h_input_tokens` in the Messages API response. Tokens served from the existing entry appear under `cache_read_input_tokens`.